**We've got a nightly job that needs `org:admin` access to the Claude Admin API. My plan was to run `ant auth login` on the box and leave the token exported. Bad idea?**

Use a different mechanism. For CI and other non-interactive workloads, which includes a scheduled job like yours, mint the `org:admin` access token with Workload Identity Federation (WIF) and skip the interactive login.

Your plan also has a practical flaw. The token that you export into `ANTHROPIC_AUTH_TOKEN` after `ant auth login` is short-lived, and nothing renews it in that variable. Once it expires, requests return 401 until the export is rerun, and sometimes until you sign in again. If a service account is involved, check the WIF permission boundaries for the role it needs.